With her cluster, database and collection in place, startup engineer Elena still has no way to match a user's question against stored articles by meaning. The Claude Cookbook tutorial "How to build a RAG system using Claude and MongoDB" (March 2024) requires a MongoDB Atlas vector search index for this. The index lets queries entered into the chatbot be searched against the records in the `hacker_noon_tech_news` collection.

Elena creates it in the JSON editor on MongoDB Atlas, names it exactly `vector_index`, and enters this definition:

```json
{
  "fields": [{
    "numDimensions": 1536,
    "path": "embedding",
    "similarity": "cosine",
    "type": "vector"
  }]
}
```

The definition declares one field of type `vector` with 1536 dimensions. Its path is `embedding`, the field where the tutorial stores each article's VoyageAI vector, and similarity is measured with `cosine`.